**Decision guide: who moves next in the On-Call Kit?**

Anthropic's On-Call Kit (anthropics/oncall-kit) is an unmaintained reference implementation in which Claude gathers evidence, proposes, verifies and communicates, while humans decide what to mitigate and when. These cases show whose move it is.

**A setup phase has finished its work.** The human moves. Each phase consists of a four-line briefing (what happens, how long, what changes, what the gate will ask), the work and a hard stop for sign-off, so momentum does not start the next one.

**The routines are ready to go live.** Routines are standing tasks that Claude runs in Slack on a schedule or trigger. Phase 4, Install, verifies that the channel can read the repo, and Claude fills real channel and tool names into short messages. Pasting them is the human's job, one at a time and smallest scope first.

**Alert-watch has spent two weeks in shadow.** Hold the mandatory review. Elapsed time does not graduate the routine, which keeps running in shadow (posting to a review channel) until the evidence clears the bar. Paging is a further go/no-go decision afterward.

**An active incident has been quiet past the policy window.** Claude may flag it stale, but only with three independent signs of abandonment and with the evidence posted. The flag nudges and never closes. A human either posts an update, which makes the incident active again, or closes it.

**A fix has shipped.** The human's fix moves the incident from active, where a human's declaration put it, to mitigated, and Claude watches the metrics. A returning symptom sends it back to active.

**The incident looks finished.** Of the four states (active, stale, mitigated, resolved), resolved can follow any of the other three, and only a human marks it.